# How to handle a worse score after turning a subagent into a tool

Step 4 of the skill in Anthropic's single-agent-loop-kit converts a subagent from a handoff target into a tool that the main agent calls. The result is scored on the eval as a new variant, meaning one measured version of the system. If that variant scores worse than the last one kept, work through these steps.

1. **Open the traces before proposing anything.** The skill puts reading first.
2. **Look for the three usual causes.** The tool's description may not say when to call it. The call may have left out a fact the subagent required. The main agent may have repeated the result without its caveats.
3. **Report what you found.** The check-in uses the layout in `SKILL.md`. Its Found part holds the comparison table, each task that changed together with the cause seen in its trace, and whatever you skipped. Add any task that now takes a different route and the edits you made to the main agent's prompt.
4. **Recommend the fix and wait.** The change is made only if the person agrees.
5. **Rerun the eval as the next variant** and compare it with the last variant that was kept:

```bash
python3 <skill folder>/scripts/compare.py .claude/hillclimb/<flow> <last kept variant> <this variant>
```

6. **Recommend reverting if the score is still worse.** The system would go back to the handoff, and `PLAN.md` gets a note of what the tool version lost on. The person decides on the revert too.